Cross-posting in a Claude Managed Agents (beta) multiagent session copies a subagent's request to the primary thread when the client has to act, such as a tool call paused for approval or a custom tool awaiting its result. A call that the server denies under the `auto` tool permission is excluded from cross-posting. Both the call's event and its error tool result show up solely on the stream of the subagent's own thread. The denial does not stop the subagent, which keeps running.